The head of customer support at a furniture retailer wants her agents working in one company Claude account. She has never had a Claude account on her work address and is looking for the place to begin.

What she needs is a new organization on the Claude Team plan, and creating one starts at the ordinary login page:

1. Go to claude.ai/login.
2. Enter her work email address.
3. Follow the onboarding prompts.
4. Select the Team plan.

The address matters, because the account creator must use a business email. A public domain such as @gmail.com, @yahoo.com or @hotmail.com isn't accepted for the creator. The Team plan also needs at least two members. This route is for starting fresh; someone who already has a Free, Pro or Max account on their work email upgrades at claude.ai/upgrade instead.